`GET /brand-templates` is the endpoint that the canva-creator skill in Anthropic's small-business plugin uses to list Canva brand templates, an Enterprise-only feature according to the skill's API reference.

```
GET /brand-templates?query={keyword}&ownership=organization
```

Four response fields matter. `id` is passed to autofill, the call that fills a template's variable fields. `title` is the human-readable name, `thumbnail.url` is a preview image, and `dataset[].label` holds the autofill field labels, such as "Headline" or "ProductName". Results are filtered by whether `title` contains the asset-type keyword.